**Can I control which geography handles the model calls for my Claude Managed Agents agent?**

Yes, on a model that supports geographic inference pinning. Add `inference_geo` to the agent's `model` object, and it pins the geography that serves the agent's model requests. The field accepts two values, `"us"` or `"global"`.

```json
{
  "name": "Research agent",
  "model": {"id": "claude-opus-5-6", "inference_geo": "us"}
}
```

With this configuration, the agent's requests to `claude-opus-5-6` are pinned to `"us"`. The value has to be permitted by your workspace's allowlist, `allowed_inference_geos`, which is checked when you save the agent, when you create a session from it, and on every turn. A model without pinning support returns a 400 if you set the field.